`bumped` is an output of the `bump-plugin-shas` composite action in `anthropics/claude-plugins-community`, which updates the pinned commit SHAs of external plugin marketplace entries. Its value is a JSON array, and every element has this shape:

```
{name, old_sha, new_sha}
```

The `name` field identifies the plugin, `old_sha` is the commit it was pinned to before the run, and `new_sha` is the commit it is pinned to after the bump.